**I already have a Claude Code project running, and yesterday I started a separate session that really belongs in it. Do I have to re-explain everything?**

Not if the session shows **Continue in project** in its sidebar menu or **Move** submenu. For a session you started yourself, choose that option and pick your existing project from the submenu. The project opens, and a message sent on your behalf asks Claude to read the session and pick up where it left off.

Your original session isn't altered: it remains in your session list, unchanged. Projects, where Claude coordinates related tasks as parallel threads from one conversation, are in public beta, and **Continue in project** doesn't appear on Team or Enterprise plans.